**Choosing the trigger for a listener**

Six triggers are available to a listener, the event-driven TypeScript script of the email-agent demo in Anthropic's claude-agent-sdk-demos repository. To react to new mail, use `email_received`; to follow what the user sends, use `email_sent`. Starring an email matches `email_starred`, archiving it matches `email_archived`, and adding a label matches `email_labeled`. Work that runs on a cron schedule uses `scheduled_time`. The chosen string goes into the `event` field of the listener's configuration, as in `event: "email_received"`, and the type of that field is `EventType`.